**Q: I'm away from my dev machine and the repo isn't cloned here. Can I still get Claude Code working on it, maybe from my phone?**

Yes. Claude Code on the web runs in your browser with no local setup, and you start it at claude.ai/code. It fits three situations: kicking off a long-running task and checking back when it's done, working on repos you don't have locally, and running multiple tasks in parallel.

Your phone is an option too, since Claude Code on the web is available on desktop browsers and in the Claude app for iOS and Android. It works with a Claude subscription.